**Q: Is Claude Startups taking applications? I heard Anthropic just opened it up to more companies.**

Anthropic did announce an expansion, but the window filled quickly. On October 6, 2026, Anthropic said it was expanding Claude Startups, its program for founders building companies on Claude, and opening it to more companies. One week later, an update dated October 13, 2026 was added to the announcement: "Our current cohort is now full, and we're not accepting new applications right now." As of that date, then, founders could not submit a new application. Anthropic pointed readers to the Claude Startups page for more details and for answers to common questions.